**Decision guide: planning an enterprise Claude deployment in the Claude 3 era**

The guidance here reflects reference answers in the evaluation set of the Claude Cookbook's Retrieval Augmented Generation guide, published July 2, 2024. It concerns Claude 3 and other older models and records what held at that time.

**Is the workload high in volume?**
For high-throughput tasks, Claude 3 Sonnet offered the best balance of intelligence and speed. Sales forecasting and targeted marketing were the named examples of such work.

**Which enterprise capability matches the requirement?**

- Long material to process: the context window held 200K tokens.
- A specialized application to connect: tool use provided the integration.
- Input that was not only text: multimodal input was supported.
- Sensitive information: Claude offered enterprise-grade security and data handling.

**Does Claude need to receive support tickets?**
Two integration styles were described, and each traded one cost for another.

Choose push when scale matters most. The ticket system delivers work through webhooks, and this is the more scalable option. It requires a public endpoint, and exposing one has security implications that the team must weigh.

Choose pull when implementation effort matters most. It is the easier of the two to build, at the price of unnecessary calls to the ticket system.

**A sample outcome.** A retailer in mid-2024 wanted to run targeted marketing at volume and connect Claude to a specialized campaign application. The guidance pointed to Claude 3 Sonnet with tool use. For its help desk, where a quick build mattered more than scale, it pointed to the pull-based approach.